A two-person team behind a board game rules assistant keeps an old and a new Docker Compose directory side by side. They added an encryption key while upgrading, decided to go back, and found `no encryption key is configured` in the log.

For self-hosted Claude Managed Agents, that message means the old release lacks the key added during the upgrade. The steps alternate between directories:

1. Copy the `CMA_STORE__CREDENTIALS_ENCRYPTION_KEY` line from the new `.env` to the old `.env`.
2. In the old directory, run `docker compose down`.
3. In the new directory, start the server with `docker compose up --build -d cma-server`. Then use `docker compose exec cma-server` to run the server binary with `reseal -config /etc/cma-server/config.yaml`.
4. Redeploy the old release.

Step 3 matters because a server with a key can't use unencrypted secrets, and `reseal` encrypts any that remain.